If a directory lists jane.doe@ and the person's Claude email address is j.doe@, the two don't match, even though both reach the same mailbox. Uppercase and lowercase letters make no difference, but the address itself must be the one the directory holds. Claude parent organizations enrolled in centralized management meet this rule in the split domains beta, on Enterprise plans and Claude Platform, whenever an identity provider's sign-in is set to "Only people in its SCIM directory".